# Choosing a prompt style for summarizing legal documents with Claude

The Claude Cookbook guide "Summarization with Claude" (published August 7, 2024) shows three ways to get structured summaries from the Messages API. All of its examples are in Python and call `claude-sonnet-5-5`.

**Good summaries already exist: use multi-shot prompting.** Multi-shot (few-shot) prompting places worked examples in the prompt, and the guide uses three document–summary pairs. They show Claude what is wanted and bring structure to the result. In the guide's run on a sublease, the summary came back in the same layout as the examples, with sections such as `<parties involved>` and `<term and rent>`, although the prompt never told Claude to copy the format.

**The desired summary is easier to describe than to show: use guided summarization.** The prompt states a framework that Claude must follow, such as a list of aspects to cover. Prompt wording also sets how verbose the summary is, how much technical terminology it uses, and whether it stays high level or goes into detail. The guide's general legal version can be handed any type of document.

**The document type and target values are known: use domain-specific guided summarization.** The framework is rewritten for one kind of document, for example a sublease agreement, which points Claude at the terms and concepts relevant to it. This is the best fit for a specific use case where the values to extract are explicitly known in advance.

These choices overlap. The guide notes that the formatted output of guided summarization could likely be reached with examples as well, so a team holding sample summaries can try multi-shot prompting for the same layout that a written framework produces.